A Plugin that sits in a member's personal marketplace is visible to the Claude Enterprise organization that it was created under. Its files are available for download from the Plugins API's version archive endpoint, and the Compliance API activity feed can record such a download. Its listing is as detailed as the listing of a Plugin in an organization marketplace, and that listing comes from the Claude API's List Plugins endpoint, `GET /v1/organizations/plugins`. Organizations with HIPAA readiness enabled and Claude Platform (Claude Console) organizations lack the Plugins API.